A spreadsheet comparing two setups for a chess-coaching app has one empty row: "Does anything look for abuse across many requests?" The app's developer knows that both setups count as Zero Data Retention (ZDR) and assumes the answer is identical.

On Claude Platform, the answers differ. Legacy ZDR is ZDR with real-time safeguards but without automated safety monitoring, the automated systems that look for patterns of misuse across many requests. Under Legacy ZDR, Anthropic doesn't store prompts or responses after the API response is returned, except where needed to comply with law or combat misuse.

Enterprise Frontier Safeguards (EFS), in beta for eligible organizations, includes that monitoring. It analyzes data stored in the organization's own cloud account, and the organization's team reviews any findings. The developer writes "no" under Legacy ZDR and "yes, against our own storage" under EFS.